**Q: Legal hold is still on me after running `/matter-intake`, yes?**

Yes. The `/matter-intake` skill in the litigation-legal plugin of Anthropic's claude-for-legal repository does not issue the legal hold. It flags the hold if it is missing, and the user issues it. During intake, the skill asks whether a hold has been issued and, if so, collects the date, scope and custodians. When no hold exists and the matter is active litigation or litigation is reasonably anticipated, the skill tells Claude to flag this urgently and to offer to run the following command after intake completes, where `[slug]` is the matter's short identifier:

```
/litigation-legal:legal-hold [slug] --issue
```